Standard API calls for generating Claude responses are eligible for zero data retention (ZDR). That eligibility is qualified: when a call uses a model from the group known as Covered Models, restrictions apply. A developer reading the ZDR status should therefore note both parts, the word "Eligible" and the Covered Models restriction beside it. These standard calls are the work of the Messages API, Anthropic's interface for prompting Claude directly.